**Q: How do I know when to stop editing content while hill-climbing a Claude app on an eval?**

Watch the test score against the noise band, meaning the range the score moves through on run-to-run variation alone. Hill-climbing (analyze failures, apply a change, rerun the fixed eval) has stalled when two or three consecutive rounds fail to lift the test score clear of that band, even though the changes should have helped. At that point, pause content iteration. Spend one full round categorizing instead: sort the remaining failures by root cause, so you can see which ones content can still fix and which come from the grader, the harness, the artifact's structure or variance.